**Pairing session: "But the bucket doesn't exist yet"**

Two engineers are scripting customer-owned storage on Amazon S3, the Enterprise Frontier Safeguards (EFS, in beta) option that keeps a workspace's Sealed Safety Data in their own cloud account.

**Mira:** The cloud team hasn't made the bucket, so I assume we wait.

**Tomas:** We don't have to. The Admin API accepts a registration before the bucket is created. The Claude Console takes what we register and fills in the setup file from it.

**Mira:** Then show me the Python SDK call.

```python
import anthropic

client = anthropic.Anthropic()

storage = client.beta.organization.external_storage.create(
    display_name="Claude retention",
    provider_config={
        "type": "aws",
        "account_id": "111122223333",
        "bucket_name": "acme-claude-retention",
        "region": "us-east-1",
    },
)

print(f"id: {storage.id}")
print(f"status: {storage.status.type}")
```

**Mira:** What comes back?

**Tomas:** An External Storage, meaning Anthropic's record of our bucket. Its `type` is `external_storage`. It has an `id`, our `display_name` and `provider_config`, a `status`, `setup_template_version`, `created_at` and `updated_at`.

**Mira:** It printed `status: pending_configuration`. Did something go wrong?

**Tomas:** No, that is the status a registration returns, and `setup_template_version` is `null` alongside it.

**Mira:** Is there anything to save?

**Tomas:** Save `storage.id`, the value that starts with `estrg_`, because the later steps need it. We also still have to fetch the setup file from the Claude Console. The API covers most steps, but not that one.